**Limiting what a Sentry token can do**

Restricting a Sentry API credential to a particular set of permissions is done with scopes on an organization auth token. Among the scopes that the sentry-api skill in Anthropic's claude-tag-plugins repository calls common, five are read scopes (`org:read`, `project:read`, `event:read`, `member:read`, `alerts:read`) and three are write scopes (`project:write`, `event:write`, `alerts:write`). Projects, events and alerts appear there in both read and write forms.